Placeholder values in an XML output template show Claude the format of each field, and `...` after an element marks it as repeating. This fragment comes from a sales report prompt:

```xml
<regional_performance>
    <region>
        <name>Region Name</name>
        <revenue>$0.00</revenue>
        <growth>0.0%</growth>
    </region>
    ...
</regional_performance>
```

The value `$0.00` models a dollar amount and `0.0%` models a percentage. The `...` line indicates that more `<region>` entries follow.